An MCP (Model Context Protocol) contributor who objects to a Maintainer's decision brings it to a Core Maintainer, with a Lead Maintainer as the next level and 7 business days as the timeline. The same route and timeline apply to someone at odds with a Working Group Lead or Interest Group Facilitator. A Core Maintainer disagreement has a longer timeline of 10 business days and a single stop, the Lead Maintainer. These paths come from the escalation matrix of SEP-2148, the MCP Contributor Ladder (created 2026-01-15).